`include_archived` is an optional boolean argument of `anthropic_beta_tunnel_certificates`, the Anthropic Terraform provider's data source for listing the certificates registered against a tunnel. It decides whether archived certificates appear in the results. The default is false, so archived certificates are left out of `items` unless the argument is set to true.

```hcl
data "anthropic_beta_tunnel_certificates" "example" {
  tunnel_id        = "tnl_..."
  include_archived = true
}
```